**Reviewer's checklist for adverse event text drafted by Anthropic's clinical trial protocol skill**

The Step 4 file `04-protocol-operations.md`, part of the clinical trial protocol skill in Anthropic's life-sciences repository, sets what Claude should generate on adverse events (AEs). A reviewer can compare a draft against it.

**Subsections and target lengths**
- 8.3.4 Time Period and Frequency for Event Assessment and Follow-Up: 50 lines
- 8.3.5 Adverse Event Reporting: 50 lines
- 8.3.6 Serious Adverse Event Reporting: 80 lines
- 8.3.7 Reporting Events to Participants: 30 lines
- 8.3.8 Events of Special Interest: 30 lines
- 8.3.9 Reporting of Pregnancy: 40 lines

**Checks for 8.3.5**
- Nine items are required per AE: term, start date, stop date, severity (CTCAE Grade 1-5), seriousness (serious adverse event criteria met, yes/no), relationship, action taken, outcome and treatment.
- The term begins as the participant's words and is translated into medical terminology.
- Relationship runs Not Related, Unlikely, Possible, Probable, Definite. Outcomes are resolved, resolved with sequelae, ongoing or fatal.
- A version of the Medical Dictionary for Regulatory Activities (MedDRA) is named for coding all AEs, with Lowest Level Term, Preferred Term and, for analysis, System Organ Class assigned.

**Checks for 8.3.8**
- For drugs and biologics, the skill's list covers infusion reactions (hypersensitivity, cytokine release syndrome); cardiac, renal, hepatic and neurological toxicities; and hypersensitivity reactions such as anaphylaxis. Immunotherapy adds pneumonitis, colitis, hepatitis, endocrinopathies, dermatitis and neuropathies, and oncology interventions add tumor lysis syndrome.
- For devices, it covers malfunctions, migration or displacement, fracture or breakage, device-related infections, need for removal or revision, and device-related thrombosis or embolism.